An e-commerce team's nightly inventory report fails one evening, and its scheduled deployment is paused automatically. The next morning, `ant apply` exits with `refusing to apply`, though nobody recalls touching anything.

`ant apply` is the CLI command that syncs Claude API resources with files. It treats pausing or unpausing a deployment as an edit made outside those files, and an automatic pause following a failed run counts as well. CLI version 2.18.0 and later refuse any deployment paused or unpaused since its last apply.

The refusal can be cleared with a flag:

```bash
ant apply --force
```

Two cautions apply. The flag also overwrites any other outside changes, so the team first confirms that nobody made any, then uses it for this one apply only. And forcing leaves the deployment paused: `--force` does not unpause it.